# Quiz: cost and behavior of a Claude Sonnet 5 triage agent

All questions concern Anthropic's August 2026 measurements of a 20-issue triage job on Claude Sonnet 5, three runs per configuration.

**1. Deferring tool definitions behind tool search lowered accuracy. True or false?**
False as measured. Whether the added definitions, taken from public MCP servers, were loaded or marked `defer_loading`, each run got 15 to 18 of 20 labels right by exact match with gold labels. No run called a catalog tool or tool search.

**2. A public GitHub MCP server was attached through the MCP connector. What did deferring its toolset change?**
Cost fell 20%, from $0.70 to $0.56 per run, and the scores were 17, 16 and 16 in both arms. Tool use changed too: with the toolset loaded, every run called `issue_read` 3 or 4 times; with it deferred, and no tool search tool in the requests, the server's tools were never called.

**3. Rank the three final-answer formats by cost.**
The one-line answer was cheapest at about $0.49 a run, the two-line answer came next at about $0.57, and the memo was most expensive at 2.8 times the one-line cost.

**4. What did the memo instruction ask for, and how much did it write?**
It asked for six headed sections (problem summary, evidence, duplicate check, recommended label, next steps and confidence) and said "Be thorough and explicit." Its output tokens were six times those of the two-line LABEL and SUMMARY answer.

**5. Did `max_tokens` keep the short answers short?**
No. The cap was 700 for the one-line and two-line formats and 3,000 for the memo, and not one response reached it.